**Destructive operations, secrets and missing inputs: what the MCP quickstart holds back**

Three kinds of reasons keep certain Claude Managed Agents endpoints out of reach of a chat user working through the TypeScript MCP server in anthropics/claude-quickstarts (`managed-agents/mcp-server-typescript`). Destructive infrastructure operations are one, which rules out `sessions.delete` and `environments.*`. Secrets are another, and they account for the absence of `vaults.*` and `credentials.*`. The third is practical: a person in a chat window won't have the tokens or file IDs that the call requires, so the server offers no tool for `sessions.resources.add`.